Halfway through a long refactor, Priya's teammates sometimes swap to a different model, and she only finds out afterwards. As team lead she wants a way to stop the swap, ask for a confirmation, or attach a note to it.

Hooks in Claude Code fit this goal. Version 2.1.251 (August 28, 2026) added two hook events tied to changing models: `PreModelSwitch` and `PostModelSwitch`. They can block, confirm, or annotate a model switch, which covers all three of her wishes.

That release also gave more information to `SessionStart` hooks that run on resume. They began receiving the session's staleness and the estimated re-cache cost, so a hook of Priya's can see how stale a resumed session is and what re-caching it is estimated to cost. She runs `claude --version` on each machine to check that it has 2.1.251 or later.